# Design Note for Owners: Access and Web Controls in Claude Cowork

This note is for Team and Enterprise plan owners who are deciding how members use Claude Cowork, the feature that lets Claude carry out multi-step knowledge work on a person's behalf.

**Where members get Cowork.** Claude Desktop for macOS, Windows and Linux (beta) offers Cowork on every paid plan, which covers Team and Enterprise along with Pro, Max and Ultra. Web and Claude Mobile are different. Team has Cowork there in beta, while Enterprise has it only once an owner enables it. The Claude in Chrome side panel, which begins a Cowork session as soon as it is opened, works on all paid plans, but an Enterprise owner has two things to enable first: Claude in Chrome and Cowork in the cloud.

**What egress permissions cover.** Cowork's agentic nature and internet access give it unique risks. Network egress permissions govern outbound network access, and Cowork respects the ones currently set. They do not apply to these:

- the web fetch tool
- the web search tool
- MCPs, including Claude in Chrome

Web fetch has its own boundary, since it runs server-side and can reach only search results and URLs that the user has shared.

**Which setting to use.** Tightening egress permissions will not stop web search or Claude in Chrome, so an owner who wants either one off uses its own setting. Web search is turned off in **Organization settings > Capabilities**, and that applies to both Cowork and Chat. Claude in Chrome is turned off in **Organization settings > Claude in Chrome**.